The month-end-prep skill in Anthropic's small-business plugin tells Claude to state the scope of a duplicate scan after checking a Xero ledger. The wording it gives is "bills and invoices, not bank lines". Saying what was scanned lets the business owner know what a clean result covers. The mapping for the Xero check is kept in `xero-reconcile.md`, another file of the same skill.